Marta is wiring up a build script for her team's agent project. Until now she has kept a text file of setup steps, and she wants the setup saved once on Anthropic's side with an identifier her code can hold on to.

The Claude API's beta Create Environment endpoint does this. A `POST` to `/v1/environments` creates a new environment with the configuration she supplies. Just one body parameter is mandatory, `name`. The other four, `config`, `description`, `metadata` and `scope`, can all be left out, so her first request can be very small:

```bash
curl https://api.anthropic.com/v1/environments \
    -H 'Content-Type: application/json' \
    -H 'anthropic-version: 2026-10-21' \
    -H 'anthropic-beta: managed-agents-2026-04-01' \
    -H "Authorization: Bearer $ANTHROPIC_API_KEY" \
    -d '{"name": "build-helper"}'
```

The response is an environment object whose `id` looks like `env_...`.